When `model`, `service_tier` or `speed` shows `null` in the Claude API's legacy Messages usage report (`GET /v1/organizations/usage_report/messages`), the request did not group by that field. The same `null` appears for `account_id`, `api_key_id`, `context_window`, `inference_geo`, `service_account_id` and `workspace_id` when they are not grouping dimensions. Breaking usage down along any subset of these nine fields, which can put several items in one time bucket's `results` list, is the job of the `group_by[]` query parameter.

```bash
curl -G https://api.anthropic.com/v1/organizations/usage_report/messages \
    -H 'anthropic-version: 2026-10-21' \
    -H "Authorization: Bearer $ANTHROPIC_API_KEY" \
    -d 'starting_at=2025-08-01T00:00:00Z' \
    -d 'group_by[]=service_tier'
```